`extraQueryParams`, `extraBodyParams` and `extraHeaders` are options of `RequestOptions::with()` in the Anthropic PHP SDK. They add undocumented or extra query parameters, body parameters and headers to a request for any Claude API endpoint. Keys use the API's own spelling, such as `max_tokens`.

```php
use Anthropic\RequestOptions;

$client = new Client();

$message = $client->messages->create(
    maxTokens: 1024,
    messages: [['role' => 'user', 'content' => 'Hello, Claude']],
    model: 'claude-opus-5-6',
    requestOptions: RequestOptions::with(
        extraQueryParams: ['my_query_parameter' => 'value'],
        extraBodyParams: ['my_body_parameter' => 'value'],
        extraHeaders: ['my-header' => 'value'],
    ),
);
```